Two records in an observability backend with an identical trace ID and an identical span ID, both exported by the Claude API, are one span that was delivered twice. A pipeline can keep one and discard the other by using that pair of IDs as its deduplication key. Repeats like this are expected, because the Claude API's OpenTelemetry export to destinations works on an at-least-once basis.